**Go/no-go call: seven questions for the migration lead**

Read these aloud before anyone changes the cluster. The work is the move of self-hosted Claude Managed Agents sandboxes to the Agent Sandbox `v1beta1` API on Google Kubernetes Engine (GKE), whose automatic upgrades replace `v1alpha1`. A "no" on any line postpones the move.

1. **Is the server on the latest release?** It must be there before the sandboxes move.
2. **Do we have that release's archive, with its images pushed?** The sandbox chart is upgraded from the archive's top directory.
3. **Is the operator's Helm acceptable?** Helm 3 qualifies, and so does Helm 4.1.1 or later. A Helm 4 version below 4.1.1 doesn't.
4. **Does the operator hold cluster administrator rights?** The move requires them.
5. **Are the values edits prepared?** Each environment's sandbox values file, `cma-values.yaml`, loses `gke.sandboxAPIVersion` if it was set, and any `image.tag` or `image.references` in it matches the server's release.
6. **Have we planned for the disruption?** Sandboxes can stop working from the cluster upgrade until the move ends, so the whole span counts. We should have rehearsed on a staging cluster, picked an hour with few running sessions, and turned off automated sync such as Argo CD's. Sync stays off until its source matches our changes.
7. **If a product upgrade is part of this change, is the order right for our GKE version?** On a cluster before 1.36.3-gke.1767000, the release upgrade of self-hosted Claude Managed Agents finishes first, and the move waits until we are sure we'll keep the new release. On 1.36.3-gke.1767000 or later, we upgrade the server chart and then take our GKE version's migration path, which replaces the upgrade guide's `helm upgrade` for the sandbox chart.

One case ends the call early. On 1.37.2-gke.1325000 or later, GKE removes `v1alpha1`, and the cluster needs the recovery procedure instead of starting with the move.